**Risk Flagging in the Business Pulse Skill**

The business-pulse skill belongs to Anthropic's small-business plugin, published in the GitHub repository anthropics/knowledge-work-plugins. It has Claude pull data from a business owner's connected tools and produce a one-page snapshot called the pulse. Step 3 of the skill is a proactive scan for risks the owner can act on.

Four kinds of record are scanned. The first comes from the ledger, meaning the owner's accounting system: invoices more than 30 days past due, each reported with the customer, the amount and the number of days overdue. The second comes from HubSpot: deals that have had no activity in 7 or more days, and deals that remain open although their close date has passed. Mail supplies the third: threads marked urgent, or threads containing "escalation," "complaint," "cancel," or "refund." The fourth covers payment processors, where failed or pending PayPal, Square or Stripe transactions are flagged when they exceed the threshold in `reference/thresholds.md`, which is 200 in the business's currency.

Finding a risk is only half the step, because each entry must name a specific record and a next step. The skill calls "some overdue invoices" useless and offers this line as actionable: "USD 3,400 from Acme Corp, 47 days overdue, no response since Mar 12".

Findings from different tools are also meant to be joined. The skill says cross-connector synthesis is where it "earns its keep," since that is what makes a pulse more useful than opening each tool in turn. Its example is a Slack message that relates to a stalled HubSpot deal. Claude surfaces that link in the #1 Priority section, the part of the pulse that holds the single most important thing needing attention today.